**Part of our stack is pinned to `claude-haiku-4-5-20251001` and part to `claude-sonnet-4-6`. Do we have to upgrade before using thinking?**

No upgrade is needed, since both support thinking, the Claude Platform feature for reasoning before an answer. The supported model IDs, grouped by family, are:

- **Fable:** `claude-fable-5-2`, `claude-fable-5-1`, `claude-fable-5`
- **Mythos:** `claude-mythos-5-2`, `claude-mythos-5-1`, `claude-mythos-5`, `claude-mythos-preview`
- **Opus:** `claude-opus-5-6`, `claude-opus-5-5`, `claude-opus-5`, `claude-opus-4-8`, `claude-opus-4-7`, `claude-opus-4-6`, `claude-opus-4-5-20251101`
- **Sonnet:** `claude-sonnet-5-6`, `claude-sonnet-5-5`, `claude-sonnet-5`, `claude-sonnet-4-6`
- **Haiku:** `claude-haiku-5-5`, `claude-haiku-4-5-20251001`

In the Messages API thinking is on by default; where it is off by default, set the `thinking` parameter to turn it on.